**How to build a prospect list with the Specter plugin for Claude**

Building a targeted prospect list is one of three uses that Specter's Claude marketplace listing gives for its plugin. The other two are finding a next investment and identifying promising hires. The steps below follow the capabilities in the listing, all of which operate within the conversation with Claude.

1. **Describe the target.** Specter takes a plain-English description of what you are looking for, so write the request as ordinary sentences.

2. **Look up companies and people.** The plugin includes `find_company`, `find_person` and `find_investor`, one tool named for each type of subject. It also includes a tool called `get_entity_memberships`.

3. **Find contact details.** The listing names this as something you can do in the same conversation, and the tool set includes `get_person_email`.

4. **Build the list.** Specter's lists can cover companies and people. Four tools carry "list" in their names: `create_list`, `get_lists`, `get_list_items` and `delete_list`.

5. **Save the search and come back to it.** According to the listing, revisiting a saved search is a way to discover new matches. The two tools named for saved searches are `create_saved_search` and `delete_saved_search`.

Someone looking for hires or investments has the same capabilities to work with: a plain-English description, contact details, lists of companies and people, and saved searches to return to.